`bucket_width` left unset on `GET /v1/organizations/analytics/user_cost_report`, the legacy Claude Enterprise per-user cost report, means no time series is produced. Each row instead aggregates the entire requested range. In that mode `starting_at` and `ending_at` are each rounded down to the hour, so a request running from 09:30 to 17:45 is aggregated from 09:00 to 17:00.

```http
GET /v1/organizations/analytics/user_cost_report?starting_at=2026-03-02T09:30:00Z&ending_at=2026-03-02T17:45:00Z
```